# Glossary: CloudTrail terms for an EFS bucket on Amazon S3

These entries apply to customer-owned storage on Amazon S3 in Enterprise Frontier Safeguards, which is in beta.

**Role assumption.** Anthropic reaches your bucket by assuming IAM roles in your AWS account. AWS CloudTrail records each assumption there.

**Event history.** The CloudTrail view that holds those records. It needs no setup, keeps them for 90 days, and displays a single AWS region at a time. Select `us-east-2` to find Anthropic's calls.

**Source identity.** A value on each record that names the kind of work being done. All later calls in the same session carry it as well.

**Data event.** An S3 object read, write or delete. **Event history** leaves these out. CloudTrail records them once you turn on data event logging for the bucket, and AWS charges for that logging.

**Expected refusal.** A role rejecting a request from **Test setup** or from Anthropic's daily check in which the external ID or the source identity is missing or wrong. Your roles must refuse such requests.

**Unexpected refusal.** A role rejecting a request that has your external ID and a source identity the role accepts. An AWS organization policy might be blocking Anthropic.

**"Anthropic could not assume the verify role".** The opening words of a first `message` that can appear in `failed_checks` when the Admin API activate request fails. Work through three causes in order:

1. The bucket is new and its roles have fixed names like `anthropic-efs-ingest`. Delete the External Storage (the registered bucket), register a new bucket name, and use Anthropic's setup file.
2. The setup wasn't created from that file.
3. An AWS organization policy blocks Anthropic.